firecrawl-mcp-server is an existing MCP (Model Context Protocol) server that adds web scraping capabilities to Claude. A developer connects it to Claude Code, which has a built-in MCP client, so that Claude can scrape the web as part of a development workflow. The `claude mcp add` command is how MCP servers are added to Claude Code.